`self._lock` is the `threading.Lock` that the `InstantCompactingChatSession` class creates in its constructor, in the Claude Cookbook's Python recipe "Session memory compaction". The class builds its session memory, a summary of the conversation with Claude, on a background thread. The lock keeps the class's state thread-safe so that this thread can safely update the shared memory.

```python
# Background update tracking
self._update_thread: threading.Thread | None = None
self.last_update_time = None
self._lock = threading.Lock()
```